The API docs path `api/beta/organization/analytics` holds the endpoint reference for the Claude Enterprise Analytics API. Its full address is https://platform.claude.com/docs/en/api/beta/organization/analytics. The reference covers the endpoints through which a Claude Enterprise organization retrieves engagement, adoption, and cost data across Claude products such as chat, projects, and Claude Code. Calling those endpoints requires an Analytics API key, which the primary owner creates in claude.ai. A Console Admin API key (`sk-ant-admin01-...`) cannot call them.